**People keep saying "legacy Usage and Cost API" and "Usage and Cost Analytics API." How can I tell which one an inherited script is using?**

Look at the paths and headers. The legacy Usage and Cost API is two endpoints, `/v1/organizations/usage_report/messages` and `/v1/organizations/cost_report`, and its requests carry no beta header. Those two endpoints aren't available to Claude Enterprise organizations.

The Usage and Cost Analytics API is the one such scripts migrate to. It lives at `/v1/organizations/analytics/usage` and `/v1/organizations/analytics/cost`, is in beta, and requires this header on every request, alongside `anthropic-version`:

```
anthropic-beta: analytics-usage-cost-2026-08-24
```

A script built on the SDK or the `ant` CLI may not show the header, since both send it automatically.